**Questions Before Launch: Tool Use with the Claude API**

*A warehouse team is about to release an assistant that adjusts stock counts through the Claude API. Its tools are functions that the application defines for Claude to call, each with a name, a description and an `input_schema` written in JSON Schema.*

**We wrote an `input_schema` for every tool. Do we still check the arguments in our own code?**
Yes. Validate tool inputs every time, before the tool executes. For a stock adjustment, the application can confirm that the item code exists in its database and that the new quantity is not negative, and only then change the record.

**Our internal system has dozens of operations. Can we expose all of them?**
Keep the list short and centred on the assistant's task. Too many tools can confuse the model. An assistant that handles stock counts needs lookups and adjustments, so operations for shift scheduling or forklift maintenance can stay out of its requests.

**The demo worked. What else is there to test?**
One successful conversation covers one scenario, and tool interactions should be tested in many. The aim is to verify that Claude uses the tools correctly as the situation changes. The team's list could include these cases:

- A worker gives a complete request with an item code and a quantity.
- A worker omits the item code.
- A request needs a lookup first and an adjustment afterward.
- A question needs no tool at all.
- A request fits two tools almost equally well.

For each case, record which tool Claude chose, what inputs it sent, and whether the validation step accepted them.